When a Claude Code session moves from one directory to another, the destination's environment variables join the session. The `env` blocks in the new directory's `.claude/settings.json` and `.claude/settings.local.json` are applied over the values that the old directory supplied. This layering needs Claude Code v2.1.246 or later, and the command that moves the session and triggers it is `/cd`.